**When profile settings pull against each other**

Having California among the states where employees work while holding an aggressive non-compete posture is treated as a contradiction in Anthropic's Employment Counsel plugin. So is setting risk posture to aggressive while keeping "every termination goes to outside counsel". If an edit would produce a mismatch like these, Claude is told to point out the tension to the user. The rule, headed "Flag internal inconsistency," belongs to the employment-legal `customize` skill in anthropics/claude-for-legal.